**Lab: exhaust the worker pool on purpose**

This lab uses a throwaway development Docker Compose stack of self-hosted Claude Managed Agents. Workers are the processes that poll the environment and run each session in a sandbox container. Use one terminal for `docker compose` and `docker`, and another for the `ant` CLI.

**Step 1. Confirm that workers are alive.** Run `docker compose logs sandbox`. This matters because a stack with no polling worker shows the same symptom that you're about to cause: the agent replies, but its tool call never finishes. If workers exited with a message naming `CMA_DOCKER_SOCKET`, set that variable in `.env` to the Docker daemon's socket path and run `docker compose up -d` again.

**Step 2. Take every worker.** Create 10 sessions and send them nothing. The stack has 10 workers, each running one session's container at a time. Creation alone claims a free worker, and a session with no message holds it for up to an hour.

**Step 3. Observe the wait.** Create another session, keep its ID in `SESSION_ID`, connect, and ask the agent to run `hostname` with the bash tool. The tool call waits. Print the sessions behind the containers:

```bash
docker ps --filter label=cma-server.sandbox --format '{{.Label "cma-server.session"}}'
```

Your newest session isn't listed, since it has no container yet.

**Step 4. Recover.** Press Ctrl+C in the chat, archive each listed session that you don't use, and reconnect:

```bash
ant beta:sessions archive --session-id <session-id>
ant beta:sessions connect "$SESSION_ID"
```

The tool call finishes once a worker takes the session.